`computer_20251124` is a computer tool type that Claude Opus 5.5 does not support on the Claude API. A `tools` entry of that type returns 400 `'claude-opus-5-5' does not support tool types: computer_20251124.`, followed by `Did you mean one of` and the accepted types. Declare `computer_toolset_20260801` instead, with no beta header, no `name` and no display size. Claude Opus 5.6 and Claude Sonnet 5.6 also reject `computer_20251124`, including on Amazon Bedrock.

```json
{
  "model": "claude-opus-5-5",
  "tools": [{"type": "computer_toolset_20260801"}]
}
```